# Extended context in Claude Code

Extended context is Claude Code's name for a context window of 1 million tokens. It exists for long sessions with large codebases, and it is available only on models that support it. Those models fall into two groups, which differ in how the larger window is obtained.

The first group has the 1M window by default. It consists of the Fable models, Sonnet 5 and later, Haiku 5.5, and Opus 4.7 and later. A session on any of them needs no special model name and no `[1m]` suffix. The default is not limited to the Anthropic API: it also holds on Amazon Bedrock, Google Cloud's Agent Platform, and Microsoft Foundry, and in Claude apps gateway sessions.

The second group contains Opus 4.6 and Sonnet 4.6. For these two models, the only path to 1M tokens is the `[1m]` variant, written as a suffix on the model name, as in `claude-opus-4-6[1m]`. Whether a user can run that variant depends on the plan. API and pay-as-you-go users have full access to the variant of both models, while subscribers get it either as part of the subscription or through usage credits, depending on plan and model.

Billing follows the same split. Where a plan includes extended context, the usage stays covered by the subscription. Where a plan reaches extended context through usage credits, the tokens are billed to those credits.